**Tests and complete fixes expected in the Anthropic SDK for PHP**

A behavior change in the Anthropic SDK for PHP needs a test that fails before the change and passes afterward. If hand-written code lists fields, variants or names that generated code also carries, and leaving one out would cause a bug, a tripwire test is needed to catch the omission. When logic exists in several copies, fixing just one is not enough. Falling short on any of these points is reported as "Important" according to `REVIEW.md` in the anthropics/anthropic-sdk-php repository.